Customer-owned storage is what an organization sets up so that its Sealed Safety Data stays in its own cloud account under Enterprise Frontier Safeguards (EFS), which is in beta. It takes the form of a bucket, and EFS requires one. Sealed Safety Data consists of prompts, responses and model reasoning, encrypted in Anthropic's format, and the organization's team can't read it even there. The cloud provider bills for the storage as usual, including reads, writes and data egress, while Anthropic doesn't charge for EFS.